How much output room does an agent need at the top two effort levels? On Claude Opus 4.8 and Claude Opus 5, work at `xhigh` or `max` effort involves thinking and acting across tool calls and subagents, so the allowance should be large. Begin with 64k tokens and adjust the number up or down from there. In the Messages API, that number goes in `max_tokens`:

```json
{
  "model": "claude-opus-4-8",
  "max_tokens": 64000,
  "output_config": {"effort": "xhigh"}
}
```